**Is there any platform where the toolsets are out of beta?**

*I heard the SDK browser toolset is generally available on the Claude API and only beta on the cloud providers. We'd pick our platform around that.*

That isn't the case, so release status won't help you choose. The browser and computer toolsets in Anthropic's Python and TypeScript SDKs carry beta status on every platform that supports them:

- Claude API: beta
- Amazon Bedrock: beta
- Claude Platform on AWS: beta
- Claude Models on Google Cloud (Anthropic managed): beta
- Claude Models on Google Cloud (Google managed): beta
- Microsoft Foundry: beta

The `Anthropic` client calls the Claude API. For any of the other five, create that platform's SDK client instead.